**I found Claude for Manufacturing in Anthropic's anthropics/claude-plugins-official repository on GitHub. It's in the official repo, so I assume Anthropic maintains it and I can send a pull request?**

No. The README for Claude for Manufacturing describes the plugin as a reference implementation that is not actively maintained or monitored and is not accepting contributions. Issues and pull requests may not receive a response, and the project is provided AS IS, without warranty.

The plugin itself is a set of twelve skills for the work a plant runs on: quoting make-to-order jobs, writing nonconformances and 8Ds, diagnosing breakdowns and reporting the morning numbers, among other tasks. Underneath them sits one dataset joined out of the systems and exports the plant already has.